At the kitchen table, a father stared at his daughter's homework, unsure how to explain the idea and unwilling to just hand her the answers. ClassDojo's Homework Helper is built for that position. Tom Pryor, ClassDojo's Head of Product, said in Anthropic's ClassDojo case study that Claude helps parents stay connected to and monitor their child's education. On this feature he was specific: "Homework Helper breaks concepts down in a way that empowers parents to support learning without doing the work for their child." By Pryor's description, the father gets the concept explained in smaller parts so that he can guide his daughter, while she still completes the assignment herself. The case study presents it as one way families gain better tools to support their children's education.